# Code review: a script that resets Claude Code state for one repository

The author wanted to clear Claude Code's stored state for `~/work/my-repo` without supervision, and submitted this:

```bash
claude project purge --all
rm -rf ~/.claude/plugins ~/.claude/settings.json ~/.claude.json
```

**Line 1, command name.** `claude project purge` was the name before Claude Code v2.1.288. From that version on, the command is `claude purge`.

**Line 1, scope.** `--all` takes the place of a path and purges the state of every project at once. It also deletes `history.jsonl`, the prompt history file, outright, whereas a single-project purge filters out only the matching lines. Pass the repository's path instead.

**Line 1, confirmation.** By default the command prints its deletion plan and waits at a `[y/N]` prompt warning that the deletion can't be undone, and it proceeds only on `y`. A script needs `--yes` to skip that prompt. It also needs an explicit path, since omitting the path opens an interactive project list.

**Line 2.** Remove this line. Application-data paths under `~/.claude/` may be deleted by hand, apart from the state files to keep, such as `.credentials.json`. These three paths should stay: `~/.claude.json`, `~/.claude/settings.json`, and `~/.claude/plugins/` hold account details, preferences, and installed plugins.

The revised script:

```bash
claude purge ~/work/my-repo --yes
```

Before merging, run `claude purge ~/work/my-repo --dry-run` to see each item and the reason for its inclusion with nothing deleted, or use `-i` to step through the plan item by item. The caller should also handle exit status 1, which comes with an error when no state matches the path.